Every clear of old tool uses or thinking in a Claude API conversation forces the cached conversation to be rewritten, so a clear that frees very little is a poor trade. Two choices in a context editing configuration address this. Setting the trigger high makes clears rare and large. Setting a floor on how much a clear has to remove causes the small ones to be skipped, and the parameter for that floor is `clear_at_least`.